At 3.5, 7.5 and 11.5 years from grant, a US utility patent owes maintenance fees. Missing one opens a 6-month grace window with a surcharge, and beyond it an unintentional lapse might be revived by petition. US design patents carry no such fees: an application filed on or after May 13, 2015 gives a 15-year term from grant, and an earlier one gives 14 years. These rules are the ones stated by the ip-legal portfolio skill in Anthropic's claude-for-legal repository, which treats its computed deadlines as reference only.